**Q: My manager asks whether we need to staff anyone for Enterprise Frontier Safeguards once it's live. Isn't it set-and-forget?**

You need reviewers. Under Enterprise Frontier Safeguards (EFS, in beta) on Claude Models on Google Cloud (Anthropic managed), Anthropic Human Review is always off. The Claude Console turns it off when you save or create the workspace with your bucket. Once that takes effect, the small, specialized team at Anthropic no longer reviews the workspace's new prompts and responses, and reviewing Safety Cases becomes your team's job.

Someone also has to monitor the bucket. You have 7 days to respond, counted from when Anthropic sends a Safety Case, so any time before your team notices it comes out of those 7 days.